**Q: What's inside each background task entry that a Claude Code Stop hook receives?**

Every item in the `background_tasks` array of the `Stop` input stands for one in-flight task. It carries `id` (the task identifier), `status` (its current status), `description`, and `type`.

The `description` is free text limited to 1000 characters. Clipped text includes the marker `… [+N chars]` within the string itself.

The `type` is a friendly label such as `shell`, `subagent`, `monitor`, `workflow`, `teammate`, `cloud session`, or `MCP task`. Unrecognized types fall back to the raw discriminant, so don't treat that list as closed.

```json
{
  "id": "task-001",
  "type": "shell",
  "status": "running",
  "description": "tail logs",
  "command": "tail -f /var/log/syslog"
}
```

Extra fields such as `command` depend on the task type.